`projectMonthlyUsage(currentUsage, dayOfMonth, daysInMonth)`, from the minutes-calculation guide of the partner-built Zoom plugin (anthropics/knowledge-work-plugins), makes a linear projection of a month's usage. It divides current usage by the day of the month to get a daily average, then multiplies that average by the number of days in the month. The projected total goes to `estimateMonthlyCost`, the guide's tiered Video SDK cost calculator, which supplies `projectedCost`.

```javascript
function projectMonthlyUsage(currentUsage, dayOfMonth, daysInMonth) {
  const dailyAverage = currentUsage / dayOfMonth;
  const projectedTotal = dailyAverage * daysInMonth;
  
  return {
    currentUsage,
    dailyAverage: Math.round(dailyAverage),
    projectedMonthlyUsage: Math.round(projectedTotal),
    projectedCost: estimateMonthlyCost(projectedTotal)
  };
}
```